**Q: My Git lives at `C:\dev\env\myproject\Git` and it's on my PATH. I start Claude Code from `C:\dev\env\myproject`, yet it won't pick up Git Bash. Bug?**

That behavior is deliberate. When Claude Code on Windows locates Git Bash through the `git` on `PATH`, it passes over a `git` that is in the launch folder itself, or beneath it in a path containing `node_modules` or a virtual-environment folder such as `.venv` or `env`. Your Git is below the launch folder and its path includes `env`, so it gets skipped. The rule stops Claude Code from running an executable that a project put there. To use this Git, set `CLAUDE_CODE_GIT_BASH_PATH` to its `bin\bash.exe`.